A homepage, a logo, and sometimes a second return address remain to be added after you create an app for signing in with Claude, a beta feature, in the Claude Console. The extra address is needed when the redirect URI of your connector differs from your product's; enter it on the **Settings** tab and confirm with **Save changes**. For the other two items, save the homepage first with **Save changes** and then upload the logo, both on the **Appearance** tab.